**Q: Okay, my app is receiving Zoom meeting webhooks. What do people actually do in response to each one?**

The webhook handler in the partner-built Zoom plugin's meeting-lifecycle example suggests follow-ups for three events, written as comments in its `switch` statement. On `meeting.started`, it suggests triggering recording or sending notifications. On `meeting.ended`, it suggests processing analytics or downloading recordings. On `recording.completed`, which fires when a cloud recording finishes processing, it suggests downloading the recording and refers to `recording-pipeline.md`:

```javascript
case 'recording.completed':
  console.log(`Recording ready: ${payload.object.topic}`);
  // Download recording (see recording-pipeline.md)
  break;
```

The sample code itself only logs the meeting topic in each case, so you write the follow-up work yourself where the comments sit.